Leila supports Windows developers who work on several build servers through Code in Claude Desktop on 3P. She notices that long-used servers and newly added ones connect by different means, which makes troubleshooting confusing.

The cause is the default of `sshTransport` ("SSH connection engine", an enum key available since version 1.52386.0). It sets whether Code connects over SSH with the OpenSSH `ssh` program on the device or with the app's built-in SSH library, and it takes `auto`, `system-openssh` or `builtin`. Unset or `auto` normally means OpenSSH, but on Windows devices a host already reached with the built-in library stays on it.

For one engine on every host, Leila sets `system-openssh` or `builtin`. She sets it everywhere she manages settings, since a bootstrap server or the Admin Console that omits the key overrides device management's value.